**Q: I tried my prompt with XML tags and without them, and Claude got everything straight both times. Should I conclude that the tags make no difference?**

Try a harder prompt first. XML tags, the angle-bracket labels around each part of a prompt, are there to help Claude tell the parts apart. If Claude doesn't mix up any parts in either the tagged or the untagged reply, repeat the test with parts that are easier to confuse.

Two versions of the same document make a good case. An old and a new returns policy in a Claude Platform app is one example: send them unlabeled, then wrapped in `<old_policy>` and `<new_policy>` tags, and check whether Claude summarizes the wrong one. Since Claude's replies vary, one comparison remains only a start.